**Odd one: the encryption key on our default Claude workspace broke, and around then *all* our organization webhooks went silent, even unrelated ones. Could those be connected?**

They could. Your default workspace's encryption key can be the one that encrypts a webhook endpoint's name, description, or signing secret. If that key fails while it encrypts any of those, you might miss every event until the key works again. The gap includes the `external_key.failed` event about that very key.

This is one reason not to depend on organization webhooks (beta) alone for customer-managed encryption keys. Alert on the `cmek_key_disabled`, `cmek_key_network_blocked`, and `cmek_key_unreachable` errors from the Messages API, and catch up on missed events regularly.